Over several months, Chidi, a platform engineer, has added dozens of skills to Claude Code, some written by him and some by teammates. He suspects that many take up room in the conversation's context without ever being used, but he has been guessing at which ones to drop.

The `/skill-doctor` command in Claude Code replaces the guessing with data. For each of his skills it shows what the skill costs in context and how often it gets used. A skill with a high cost and little use is a candidate to turn off.

```
/skill-doctor
```

It has two requirements: Claude Code v2.1.252 or later, and feature-flag fetching. Once Chidi has picked the candidates, the separate `/skills` command lists his skills and lets him change the visibility of eligible ones.